In the anthropics/healthcare clinical-trial-protocol skill, which generates preliminary clinical trial protocols for medical devices or drugs, Step 3 (Intervention Details) does not finish the document. It writes Sections 6-7, on the study intervention and on discontinuation, and leaves the remaining material to the next step. Step 4 completes the protocol by adding three kinds of content: assessments, statistics and operational content.